**Newer Sonnet, same options, right? I expected Claude Sonnet 5.6 to inherit `between_tools` from Claude Sonnet 5.5.**

That option doesn't carry over. Thinking is always on in Claude Sonnet 5.6, and only Claude Sonnet 5.5 accepts `"between_tools"`. Send the value to Claude Sonnet 5.6 and the Claude API returns a 400 `invalid_request_error` that begins with `"thinking.type.between_tools" is not supported for this model.` and continues with the advice given for models that always think:

```text
Use "thinking.type.adaptive" and to minimize thinking, set "output_config.effort" to "low".
```

To stay on Claude Sonnet 5.6, leave out `thinking` and lower effort. If you need thinking fully off, use a model that allows it, such as Claude Sonnet 5.5.